One extra word matters for a crossword-publishing team whose self-hosted Claude Managed Agents stack runs on Docker Compose with `docker-compose.scale.yml`. They have restored a database backup, and a colleague's notes say to start just the server:

```bash
docker compose up --build -d cma-server
```

Those notes fit a stack without the scale file. A stack that uses `docker-compose.scale.yml` should bring up its load balancer as well, which means adding `lb` at the end:

```bash
docker compose up --build -d cma-server lb
```

The sandboxes stay off at this point, so the team can correct the restored records before the rest of the stack starts. If the release being restored is earlier than 0.16.0, its earlier service and command names apply instead.